**Following one slow request across an MCP boundary**

An on-call engineer, Tomasz, is chasing a checkout assistant that sometimes takes far too long to answer. His OpenTelemetry traces follow the request through the application, then stop where it calls a Model Context Protocol (MCP) server. A teammate patched around the gap by adding a made-up trace ID argument to every tool.

That private argument is unnecessary under the 2026-07-28 revision of the MCP specification, which documented conventions for OpenTelemetry trace context propagation (SEP-414). Propagation means passing the trace information along from caller to callee. The conventions cover three keys in `_meta`, the metadata field of MCP messages:

- `traceparent`
- `tracestate`
- `baggage`

Tomasz has the client write the trace context under these `_meta` keys and has the server read it from there. The extra tool argument can then be deleted.